Each Monday a property-management tool has Claude summarize the repair issues that tenants reported. Its Java developer wrote a start line and an end line for a custom trace entry around the call, but an exception skips the end line, and he never marked the entry as the active one.

The OpenTelemetry pattern for wrapping an Anthropic Java SDK call handles both gaps. It starts a span (the record of one operation), makes it current in a try-with-resources block, and ends it in `finally`:

```java
Span span = tracer.spanBuilder("summarize_issues").startSpan();
try (Scope scope = span.makeCurrent()) {
    // SDK call to Claude
} finally {
    span.end();
}
```

`tracer` is the application's OpenTelemetry tracer. The SDK call belongs inside the `try` block, so that `summarize_issues` contains the SDK span, which contains the Claude API span. The `finally` block ends the span even when the call throws.